**A conversation about thinking blocks and async results**

Two engineers were discussing an agent that combines preserved thinking with async tools on the Claude Messages API. Async tool calls keep running while the conversation continues. They report progress with running results and can deliver late results afterward.

*Junior:* Preserved thinking applies a prefix check to the conversation before a thinking block. Won't a late result break it, since it answers an old call?

*Senior:* No. Running results and late results are both new content placed at the end of the conversation, so they pass the check.

*Junior:* Then what fails?

*Senior:* Certain edits can. One is rewriting a result that sits before a response containing a thinking block. If you overwrite an earlier running result to show the final output, you are making that kind of edit. Send a late result instead.

*Junior:* I was planning to add the wait tool, the one Claude calls to wait on running work, only once the first slow call starts.

*Senior:* Adding that entry or editing it can fail the prefix check too. It also costs you the prompt cache, because it changes `tools`. Declare it on the first request and leave it alone.

*Junior:* And after a compaction summary?

*Senior:* Look for calls that were still running at that point. Dropping or editing such a call, or its latest result before the summary, can fail the check.

*Junior:* What happens on a failure?

*Senior:* The outcome depends on the model, so don't assume the same behavior for all of them.